**How to expand a Claude in Amazon Bedrock deployment into another geography**

Follow these steps when an application on `bedrock-mantle` opens in a new market and you want its Messages API traffic routed within that geography.

1. **Select the inference profile.** An Amazon Bedrock inference profile routes requests across multiple regions in one geography. The choices are US, EU, JP and AU.

2. **Find the regions offering that type, and see whether Claude Managed Agents is there too.** Every region in this table also offers the global endpoint.

| Type | With Managed Agents | Without Managed Agents |
| --- | --- | --- |
| US | `ca-central-1`, `us-east-1`, `us-east-2`, `us-west-2` | `us-west-1` |
| EU | `eu-central-1`, `eu-north-1`, `eu-west-1`, `eu-west-2` | `eu-central-2`, `eu-south-1`, `eu-south-2`, `eu-west-3` |
| JP | `ap-northeast-1` | `ap-northeast-3` |
| AU | `ap-southeast-2` | `ap-southeast-4` |

The endpoint types apply to the Messages API only. The middle column holds 10 of the 14 Managed Agents regions; `ap-northeast-2`, `ap-south-1`, `ap-southeast-1` and `sa-east-1` complete the set and have none of the four profile types.

3. **Pick one region for both products if you need both.** A team expanding to Japan with Managed Agents would choose Tokyo (`ap-northeast-1`) over Osaka (`ap-northeast-3`).

4. **Set log retention before launch.** Claude in Amazon Bedrock emits logs to CloudWatch and to CloudTrail. Anthropic advises keeping activity logs on a rolling basis of at least 30 days, which lets you study usage patterns and investigate potential issues.